**We want to let our pilot teams into Claude Cowork on Monday. What should I tick off first so it doesn't fall flat?**

Confirm four items before opening Claude Cowork to the pilot group:

- One user has completed a real task end-to-end.
- Your OTEL dashboards, which show the session telemetry exported to your SIEM or observability platform, are live and receiving data.
- The plugin marketplace, if you use one, is seeded with at least the Anthropic plugins relevant to the pilot teams. Plugins package repeatable workflows that your organization curates.
- A support channel is live, and escalation paths are documented.

The plugin item is marked as conditional, so it applies only where your organization has a marketplace. The other three apply to every pilot.